Moda, a plugin for Claude, handles documents and printed material as well as slides. On the document side it can create sales one-pagers, ebooks, reports, and proposal PDFs. For print, it can produce flyers, posters, and event collateral that its Claude marketplace listing describes as print-ready. A user requests these after connecting Moda and adding their brand.